**Adding your own metadata to a published MCP server**

Up to 4096 bytes of JSON (4KB) of custom metadata can travel with a Model Context Protocol (MCP) server when it is published to the MCP Registry, a service still in preview. Going over that size makes the publish fail. The allowance is meant for details specific to a publisher's own publishing process, and the registry preserves them when they are placed under this location:

```
_meta.io.modelcontextprotocol.registry/publisher-provided
```